**The company-wide Claude intro went well, but our finance team says it didn't apply to their work. What's the next step in a Claude Enterprise rollout?**

That gap is what department-level enablement addresses. It means targeted training sessions designed around each team's actual workflows, so finance would see Claude applied to the work finance really does.

Line up an executive sponsor for the sessions to signal leadership support. Work with the team leads to identify high-value use cases, and give attendees ready-to-use prompt templates. Then put a follow-up on the calendar for 2–4 weeks later. By that point people will have used Claude on real tasks, and the follow-up is where you address the questions that usage raised.